**After `400 cmek_key_disabled` on a delete, is the plugin gone or not?**

*I track deletions in our own database. A Plugins API delete of a library-marketplace plugin in Claude Enterprise returned that error. Which state do I record?*

Record it as still present. That response to `DELETE /v1/organizations/plugins/{plugin_id}` means the plugin was not deleted. Before a plugin in the library marketplace can be removed, its skills must be withdrawn from claude.ai, and that step needs your organization's customer-managed encryption key. With the key unavailable, the withdrawal can't happen, so the delete is refused. Keep the plugin ID in your queue and send the delete again after the key has been restored, which clears this failure. A delete during the outage can also return `503`.